`claude-sonnet-5` and `claude-opus-5` are the Claude API model IDs for Claude Sonnet 5 and Claude Opus 5. Both end after the major version number, because major-version releases omit the minor segment. The dateless format used from the Claude 4.6 generation onward allows this by making that last segment optional:

```text
claude-{name}-{major}[-{minor}]
```

A release with a minor version, such as Claude Opus 4.8, fills the segment in as `claude-opus-4-8`.